After a configuration edit, Devon, who administers Claude Desktop on third-party (3P) for a game studio, sees a configuration warning, and a tool he meant to remove only from Code sessions has vanished from the whole app. The cause is how `disabledBuiltinTools` treats object entries with `surfaces`, the field that limits a removal to `"claude"` (the Claude tab) or `"code"` (Code sessions).

Only `WebSearch`, `WebFetch`, and single-site entries such as `WebFetch(domain:example.com)` accept `surfaces`. An object naming any other tool removes that tool everywhere and triggers the warning. The same happens when `surfaces` holds neither `"claude"` nor `"code"`, so Devon checks both the tool name and the spelling of the values.

A `WebFetch` object has its own exception: while Web Fetch is routed through the organization's own MCP server, the object changes nothing, and Web Fetch stays on in every part of the app.